A pet-food brand's feeding helper runs on the Claude API, and its developer has spent a week polishing the opening instructions: stay on feeding questions, refuse everything else, never change role. The chat box still accepts any text, and the screen shows whatever comes back. He assumes the wording settles how the product is classified.

On Claude Platform, an offering counts as non-promptable only when it has limits that the product enforces. A system prompt, the builder's standing instructions to Claude, helps, but a prompt alone isn't enough. He can keep the prompt and add enforcement in the app itself, restricting what end customers can send, what they can see, or both. One route is structured outputs, with Claude returning product IDs that his code looks up. Another is screening requests and replies with a lightweight model and declining anything outside feeding questions.